A machine learning engineer is curious whether any company had publicly chosen a language model in order to generate training data. Ricoh USA did, according to Ashok Shenoy, its Vice President of Portfolio Development, quoted in Anthropic's August 23, 2023 announcement. Shenoy said Ricoh USA wanted to integrate a large language model "that could produce high-quality training datasets while preserving data integrity and customer security." He gave two reasons for selecting Claude 2 on Amazon Bedrock: its proficiency in generating this data, and "its adherence to stringent standards including HIPAA and SOC II." Amazon Bedrock is a fully managed service that provides foundation models through an API. Both reasons are Shenoy's statements on behalf of Ricoh USA as of August 2023.